The Claude Agent SDK, a collection of tools for building agents on top of Claude Code, was the deciding factor when CircleCI selected Claude to power its agent Chunk. What counted was the SDK's developer experience: a clean, well-documented interface that made it fast to build. MCP integration also let the team connect to existing development tools without coordination overhead. CircleCI's team found that Claude's security posture met its enterprise requirements, and it rated Claude the strongest general-purpose model available.